**Decision guide: effective settings endpoint or Activity Feed?**

Two Claude Compliance API surfaces answer questions about an organization's settings. The effective settings endpoint (`GET /v1/compliance/organizations/{org_uuid}/settings`) returns resolved values, and the Activity Feed records events.

| Question | Use |
| --- | --- |
| What is enforced for this organization right now? | Effective settings endpoint |
| Who changed a setting, and when? | Activity Feed |
| Which Compliance Access Keys exist or once had access? | `api_keys` in the effective settings response |

For the present state, the endpoint gives values after regulatory restrictions (HIPAA, for example), feature availability, organization-type defaults and inter-feature dependencies are taken into account, so a value may differ from an administrator's choice. Nothing is snapshotted: each call reflects read time only. Changes to most of these settings, though not necessarily all, surface in the feed.

For key review, the `api_keys` array retains deactivated keys, marked `is_active: false`. It also retains keys whose only scope is the retired `read:compliance_org_settings`, which no longer grants access but stays visible for audit and cleanup. Each entry gives `type` (`compliance_api_key`), `id`, `name`, `scopes`, `is_active`, `created_at`, `expires_at` and `created_by_id`, the last being the creator's user ID or `null`. The secret is never included.

When you combine the two surfaces, mind the identifiers. The settings response puts the bare UUID in its top-level `organization_id`, the same value as `uuid` in the organizations list. On Activity Feed records, as on chat and project records, `organization_id` takes the `org_`-prefixed form instead.